A developer at a district is adapting Anthropic's `k12-lesson-differentiation` skill and notices that every math worksheet is supposed to close with a written question. She asks whether she can leave it off the Below-tier page to save space, and where the text is kept.

The skill's math reference says the question stays. Every worksheet on all three tiers must end with one open-ended reflective prompt, such as "Explain your thinking" or "What strategy did you use and why?", and it is not optional for any tier. The prompt is stored as `shared.reflect_prompt`. It must also be named in each tier's **Worksheet tasks** line in the teacher plan, because a printed task that the plan never mentions counts as a failure.

Her adaptation keeps the prompt on the below, at and above worksheets and checks that the plan names it three times.